`office-addin-manifest validate` is the check that Anthropic's claude-for-msft-365-install plugin prescribes for a generated Claude Office add-in manifest. It is run through `npx` against the manifest file:

```bash
npx --yes office-addin-manifest validate manifest.xml
```

Passing validation does not guarantee a successful deployment. If Microsoft 365 Admin Center still rejects or ignores the upload, the procedure is to match the symptom to its documented fix, edit `manifest.xml` directly, and then run the validation again.